A help desk lead, Olu, pressed the same chat button twice and found that the work had been done twice. On another day a click produced only "Something went wrong", which left him with no next step.

Two recommendations in the Actions Specification (v2) of the email-agent demo (anthropics/claude-agent-sdk-demos repository) apply. An action's handler is the async TypeScript function that executes the one-click operation. Handlers should be designed to be idempotent when possible, meaning that a repeated run leaves the same outcome as a single run. The words "when possible" are part of the advice.

Error messages should also be clear and actionable, as in this validation failure, which lists what was wrong:

```typescript
return {
  success: false,
  message: `Invalid parameters: ${validation.errors.join(", ")}`
};
```

Olu's developer reworks the handler for labelling urgent customer support emails with both points in mind.